`error.details.error_code` is the field to read when a Claude Admin API request to attach a customer-owned Amazon S3 bucket fails (Enterprise Frontier Safeguards, beta). The attach request is a workspace update, `POST /v1/organizations/workspaces/{workspace_id}`. Seven values mean the request changed nothing:

- `human_review_on_with_external_storage`
- `approval_required`
- `baa_confirmation_required`
- `workspace_policy_violation`
- `transcripts_storage_required`
- `storage_not_attachable`
- `storage_profile_mismatch`

The exception is an error whose `message` lists changes that were saved, so check the `message` as well.